# Briefing: cost caps and async tools on `anthropic_beta_deployment`

Two attributes of the `anthropic_beta_deployment` resource in the Anthropic Terraform provider govern how a deployed agent's sessions run: `budget` and `async_tools`.

**The cap.** Inside `budget`, the `limit` attribute is required. Its optional `max_list_cost` is the maximum list cost that a session may accrue. Costs are counted at list price regardless of any negotiated discount, and as a result the cap fires at or before the actual charge.

**The amount.** Both fields of `max_list_cost` are required. The `amount` is in minor units of the currency, which for US dollars means cents, and is written as an integer decimal string with no leading zeros. A value of "2500" is $25.00, while "50" is fifty cents. It is a string rather than a number so that no float rounding is ever applied.

**The currency.** The `currency` field holds an uppercase ISO-4217 code. Currently the only supported value is "USD". The accepted set is closed and grows only when a new currency is priced.

This `limit`, placed inside `budget`, sets a $25.00 cap:

```terraform
limit = {
  max_list_cost = {
    amount   = "2500"
    currency = "USD"
  }
}
```

**Async tools.** The optional `async_tools` attribute decides whether the agent can keep working and respond to messages while its tool calls run. It offers two optional nested attributes, `disabled` and `enabled`, and the schema gives neither any fields. A new deployment defaults to `disabled`. With `enabled`, the request gets a 400 if a model that the agent can use does not support async tools.